`CLAUDE_CODE_EXPERIMENTAL_MCP_EVENTS` is the environment variable used to try the MCP events beta, in which Claude Code subscribes to events from Model Context Protocol (MCP) servers. The user starts Claude Code in a local terminal with the variable set to 1:

```
CLAUDE_CODE_EXPERIMENTAL_MCP_EVENTS=1
```

Claude Code must be v2.1.345 or later. The beta is opt-in and is offered on the Pro, Max and Ultra plans.